The facilitator of a Model Context Protocol (MCP) Interest Group wants a paragraph in her group's founding page reworded. She assumes that the people who look after MCP's community pages can simply merge the edit, since they fix wording elsewhere on their own.

The MCP Governance Working Group cannot land this one. Although it stewards governance content under `docs/community/`, two kinds of page call for tighter collaboration with the owner. The first is any page with an owner assigned outside the Governance Working Group. The second is the set of Working Group and Interest Group charter pages, which are gated to Core Maintainers by CODEOWNERS. Her page is such a charter. For these pages the Governance Working Group proposes changes and works with the owner, but it does not land them. She can ask the group to propose the rewording, and the page remains gated to Core Maintainers.